**The step that follows going live**

Switching a Claude API workload to a faster configuration is not the last action of a measured latency search. The figures that justified the switch came from passes over eval tasks, and one more look is taken in production. It uses the percentile chosen for the search, the one at which the report stated seconds. This is the after-cutover check of the production timing logs.